A theater's lighting technician, who also maintains the crew's cue-sheet assistant, copied file locations straight out of his Windows file browser. The instructions for Claude now contain these lines:

```markdown
See reference\cue_numbering.md
Run scripts\check_cues.py
```

The folder is an Agent Skill, and Claude navigates a Skill's directory like a filesystem, reading files and running scripts through bash. Paths in a Skill must all use forward slashes, and Windows-style paths should not appear anywhere in it. The corrected lines are:

```markdown
See reference/cue_numbering.md
Run scripts/check_cues.py
```

This is an item on Anthropic's pre-sharing checklist under code and scripts, and it asks for all forward slashes, so the technician should search `SKILL.md`, the reference files and the scripts for backslash paths. Afterwards he can test with real requests to verify that Claude navigates the directory structure correctly.